Pedagogy, Rigor, Output/Formatting and Model Scaffolding are the four top-level categories used to sort the criteria for evaluating AI-generated K-12 classroom materials in the GitHub repository anthropics/k12-teacher-skills. They are abbreviated `P`, `R`, `O` and `M` respectively. In each rubric CSV in the repository's `evals` directory, a criterion's category letter appears in the `Bucket` field.